A developer at a meal-kit delivery company keeps a checklist of admin chores that she clicks through each Monday: reviewing who has access, noting what the company spent on Claude, and collecting activity records. She wants a script to do this and does not know where to begin.

Managing a Claude organization from code takes two steps. First, she gets a credential for the script, which is an Admin API key or token. Second, she picks the API that matches each chore. The Admin API manages members. The Usage and Cost Analytics API reports token usage and cost. The Analytics APIs report either Claude Code use or how people use Claude in Claude Enterprise. The Compliance API reads activity records. Her three chores therefore map to the Admin API, the Usage and Cost Analytics API, and the Compliance API, and obtaining the credential comes before any of those calls.